An engineer at a chemical plant, Rashid, is sketching an automation in which the valve-control system looks up its tools from the central catalog of Model Context Protocol (MCP) servers. A failed lookup could lead to a spill.

That design conflicts with the Terms of Service of the official MCP Registry, which is currently in preview. Developers agree not to use the Registry for any activity where its use or failure could lead to death, personal injury or environmental damage. Rashid has to keep the Registry out of the valve-control system.

A neighboring prohibition concerns data: the official MCP Registry may not be used to process or store any data subject to the International Traffic in Arms Regulations, which the U.S. Department of State maintains.